A photo of a whiteboard and a typed sentence are treated alike when they sit in front of a late result, meaning a `tool_result` block that an application sends to the Claude Messages API for an async call already answered as running. Neither block type is exempt from the ordering check, so swapping a text block for an image block in that position changes nothing. Both count as other content, and the request fails with the 400 error `` `tool_result` blocks must come before other content ``.